Before each partner call, an account executive pastes news clippings into a chat by hand so that the summary contains real figures. Her team's developer wants the assistant to fetch that material itself. Tools in the Claude Agent SDK do this, and Stage 1 of the Python guided demo in Anthropic's agent-sdk-workshop repository shows the effect. The developer edits `config.py`:

```python
ENABLE_TOOLS = True
```

He then re-runs `./workshop demo` with the same request about the fictional Tinplate Merchant Systems. Yellow `→ calling ...` lines show the agent, running `claude-sonnet-4-6`, using tools such as `mcp__research__search_company_news`. The resulting briefing is grounded in what the tools returned: specific dates, dollar figures and recent product launches, all cited. A cross-referencing follow-up such as "who did they hire recently and where did that person come from?" sends the agent back to its tools.